**Unscoped API key in Ruby: is the workspace a one-time thing?**

*My key isn't tied to a single workspace. I figured I'd mention the workspace on my first Claude API call and be done with it.*

Once isn't enough. In the Anthropic Ruby SDK, a key that isn't scoped to one workspace must name one, and you do so by passing `workspace_id:` on each `create` call. The value is the workspace's ID, which has the form `wrkspc_...`:

```ruby
message = client.messages.create(
  model: :"claude-opus-5-6",
  max_tokens: 16000,
  workspace_id: "wrkspc_...",
  messages: [{ role: "user", content: "Name three prime numbers." }]
)
```

Search your code for every `create` call made with that key and add the argument to all of them.